The Valuation Summary in Task 5 of Anthropic's initiating-coverage skill consists of one chart and one table. The chart is the valuation football field, `task4_charts/chart_32_valuation_football_field.png`, which is marked mandatory. The table is read from the model's Valuation Summary tab with the XLSX skill and covers DCF (discounted cash flow), Comps (comparable companies) and, if applicable, Precedent Transactions. Its columns are Method, Low Case, Base Case, High Case, Weight and Weighted Value.